**Replacing every occurrence of a string in a file (Python Agent SDK)**

Renaming a variable throughout one file means swapping all matches of the old text. In the Claude Agent SDK for Python, that is done by setting `replace_all` to True in the `Edit` tool's input, because the option is False unless specified. The same input carries the original text as `old_string`, the replacement as `new_string`, and the target file as `file_path`, which is an absolute path.

```python
{
    "file_path": "/home/dev/app/main.py",
    "old_string": "user_cnt",
    "new_string": "user_count",
    "replace_all": True,
}
```